**Troubleshooting: Claude Console invitation problems**

These entries cover invitations to a Claude Console organization, which are handled on the Members page at platform.claude.com/settings/members.

*A teammate wants to invite or remove someone but is not an Admin.* Member and invitation management in the Claude Console belongs to organization Admins and to nobody else. An Admin has to log in and do it.

*The new person is listed with a "Pending" badge.* This is the expected state right after an invitation goes out. Newly invited users are sent an invite by email and are displayed on the Members list as "Pending." The invitee's next step is to accept through that email.

*The invitee has not acted on the email for a long time.* Claude Console invitations do not stay open indefinitely. The window for accepting via email is three weeks, so check how long ago the invite was sent.

*The invitation went to a mistyped or wrong address.* An Admin can revoke it. On the Members page, find the "Pending" entry for that address and click the trash can icon to its right. A modal titled "Revoke invitation?" opens, and clicking "Revoke" there confirms the action.

*The goal is to work with members of one Workspace.* The invitation steps on the Members page apply to the overall Console organization. A specific Console Workspace has its own instructions, in the Claude Help Center article "Create and manage Workspaces in the Claude Console."